Automatic retries cover two errors that an MCP tunnel client in Claude Enterprise can log. If you're about to ask an Owner for a replacement token, read the message first, because a different token makes no difference to either error. Give the tunnel client time to try again on its own when the log shows `HTTP 503 Service Unavailable` or `authentication service unavailable`.